**Breaking change 3 (Claude Fable 5 to Claude Fable 5.1)**

Breaking change 3 is the entry in the guide to migrating to Claude Fable 5.1 from Claude Fable 5 that holds the published explanation of preserved thinking. It sets out the three-step check and gives the append-only form of each edit. Preserved thinking is the Claude API requirement that a replayed `thinking` block's preceding conversation match its `signature`. Anyone new to the check should read this entry first.